**Does /review-contract write replacement wording for every clause?**

Not for every one. In the Clause-by-Clause Analysis produced by the /review-contract skill of Anthropic's Legal Productivity Plugin, each major clause category gets a GREEN, YELLOW or RED label, and specific redline language appears only when the label is YELLOW (negotiate) or RED (escalate). The block repeated for each major clause is:

```
### [Clause Category] -- [GREEN/YELLOW/RED]
**Contract says**: [summary of the provision]
**Playbook position**: [your standard]
**Deviation**: [description of gap]
**Business impact**: [what this means practically]
**Redline suggestion**: [specific language, if YELLOW or RED]
```

The first four fields carry no color condition. They summarize the provision, state your organization's standard from its negotiation playbook, describe the gap between the two, and explain the practical effect.